A developer who needs to refer to Claude Opus 4.5 on the Claude API has two strings available. One is the undated alias, written `claude-opus-4-5`. The other is the full model ID, which ends in an eight-digit date: `claude-opus-4-5-20251101`. Some cloud platforms, such as Amazon Bedrock, identify this deprecated model with a differently formatted string, so the ID has to be chosen for the platform being called.